Yuki designs the chat window for a data-analysis product that streams from the Claude Messages API. Her renderer assumes every new piece of a reply is plain text, and she wants a checklist of everything else it might have to draw.

Her checklist comes from the `content_block` field of the `content_block_start` stream event, which can be one of twelve types. `TextBlock` holds text. Reasoning comes as `ThinkingBlock` or `RedactedThinkingBlock`. Tool use appears as `ToolUseBlock` or `ServerToolUseBlock`. Six types carry tool results: `WebSearchToolResultBlock`, `WebFetchToolResultBlock`, `CodeExecutionToolResultBlock`, `BashCodeExecutionToolResultBlock`, `TextEditorCodeExecutionToolResultBlock` and `ToolSearchToolResultBlock`. The twelfth is `ContainerUploadBlock`.

Yuki goes through all twelve and decides, for each one, whether her window displays it, collapses it or hides it. Her renderer then inspects the `content_block` when a `content_block_start` event arrives and picks the matching treatment.